**Worked Example: Finding an Angle with the S&P Global Sales/BD Tear Sheet**

Suppose a rep asks Claude for a Sales/Business Development tear sheet, the client-meeting briefing defined in the S&P Global plugin's tear-sheet skill (anthropics/financial-services repository), and describes the product being sold.

**Reading the relationship lists.** Each list serves its own purpose. An entry under Vendors / Technology, such as the template's sample "Snowflake — vendor (data warehouse)", marks a possible displacement or integration opportunity. Names under Partners hint at co-sell angles and mutual connections. Customers show the prospect's go-to-market and shared target customers, and Competitors give positioning context.

**Finding a reason to call.** At the end of Recent News, the "Coming Up:" label collects upcoming catalysts such as an investor day, an earnings date, a pending divestiture, a product launch or a regulatory milestone. They are drawn from earnings call commentary and M&A data on pending transactions. The template holds that these open natural engagement windows and are often the best reason to reach out.

**Shaping the question.** Because the rep described the offering, Claude ties the prospect's priorities to it. Without that description, the conversation starter would stay grounded in the prospect's strategic themes but generic about the solution.

**Testing it.** A first draft of "How are you thinking about AI?" fails the template's validation test, since it fits any company in the sector and contains no number, date, product name or initiative name from the tear sheet. The template's passing example is: "Your CEO mentioned $1B in AI investment since 2018 and 20% adoption of the iLEVEL auto-ingestion feature — how is that changing your analysts' workflows?" Its specifics demonstrate preparation.